**How to prepare for a `/policy-redraft` run**

`/policy-redraft` is a skill in the regulatory-legal plugin of Anthropic's claude-for-legal repository. It drafts a proposed markup of a policy to close a gap against a regulation. A few checks beforehand help you anticipate what Claude, following the skill's instructions, will ask for and where the result will be saved.

**Step 1: Review the plugin's config file.** The skill reads two things from `~/.claude/plugins/config/claude-for-legal/regulatory-legal/CLAUDE.md`: the policy library index and the policy owners. Look for needed values that are empty or that still show `[PLACEHOLDER]`, since either state triggers the skill's fallback behavior. When the values are filled in, Claude is told not to mention config at all, so expect no confirmation message.

**Step 2: Have the policy text within reach.** A redraft requires the current wording of the policy. If your policy library is empty and the gap doesn't name a specific policy, Claude is told to stop rather than continue. It will ask you to paste the text of the affected policy or to point it at the file.

**Step 3: Decide where the output should go.** An active matter workspace, the folder the plugin keeps for a single legal matter, takes priority, and the redraft is written there. If none is active, the file goes to the current working directory or to a location you name. Choose somewhere other than the policy library source directory, because the skill tells Claude not to write there.

**Step 4: Bring one gap at a time.** The skill handles one gap and one policy per memo and does not produce multi-policy redrafts.